# How to share an install link for a custom connector in Claude

A custom connector is an MCP server added to Claude by URL instead of through Anthropic's directory. People can type the URL by hand, but an install link fills in the **Add custom connector** dialog for them. Directory connectors are shared with their directory link instead.

**1. Start from the template.**

```text
https://claude.ai/customize/connectors?modal=add-custom-connector&connectorName=NAME&connectorUrl=ENCODED_URL
```

**2. Fill in the query parameters.** Leave `modal` as `add-custom-connector`, the value it must have. Set `connectorName` to the display name the user should see. Set `connectorUrl` to your MCP server URL in percent-encoded form. A server at `https://mcp.example.com/` named Example produces:

```text
https://claude.ai/customize/connectors?modal=add-custom-connector&connectorName=Example&connectorUrl=https%3A%2F%2Fmcp.example.com%2F
```

**3. Make a second link for organization Owners if you need one.** The same parameters on the admin path prefill the org-wide connector dialog:

```text
https://claude.ai/admin-settings/connectors?modal=add-custom-connector&connectorName=NAME&connectorUrl=ENCODED_URL
```

**4. Place the link.** It can go in your own documentation, behind a **Connect to Claude** button, or in an onboarding email.

**5. Tell users what they will see.** Following the link opens the dialog on claude.ai with the name and URL already entered, along with a notice that the values came from an external link. Anyone who is signed out is asked to sign in first and then reaches the prefilled dialog. Nothing is added until the user reviews the values and confirms.

The link only prefills the form. It cannot skip the user's review, and it gives your server no permissions beyond those the user has confirmed.